To trace a passage back to its paper, an agent's data needs more than the passage. In the dataset behind the March 14, 2024 Claude Cookbook tutorial "Claude RAG agents with LangChain v1", every row records the paper's `title`, `summary`, `authors` and `categories`, a link in `source`, dates in `published` and `updated`, and the identifiers `doi`, `chunk-id` and `id`, among other fields. The passage of paper text itself sits in `chunk`. That is the record layout of `jamescalam/ai-arxiv2-chunks` on Hugging Face Datasets.